**Finding the gaps in a panel's evidence**

A hiring panel can reach its debrief without noticing that no scorecard addresses one of the role's required competencies. Claude Cowork can expose such a gap when the criteria are included with the data: put the competency rubric and interview plan in the same folder as the scorecards, and agreement and omissions get judged by the standard you set for the role. The request that triggers the comparison in the debrief prompt is "which competencies weren't covered."